**Is there an "else" branch for `JsonValue.Visitor`?** I care about booleans only, and writing six more methods in my Anthropic Java SDK code feels silly.

Yes, `visitDefault` plays that role. When you pass a visitor to `JsonValue.accept(...)`, every method you didn't implement forwards to `visitDefault`, so a partial visitor is allowed:

```java
String result = jsonValue.accept(new JsonValue.Visitor<>() {
    @Override
    public String visitBoolean(boolean value) {
        return "It's a boolean!";
    }
});
```

Watch out for the default behavior, though. Out of the box `visitDefault` throws, so this visitor raises an exception for a number, a string, an array, an object, a null or a missing value. Override `visitDefault` as well if those remaining types should be handled without an exception.